**Entering a dollar limit for an organization**

To restrict how much one organization draws from its billing account (the tenant's pool of credit) in Claude for Government, a tenant administrator fills in a dollar amount for the **5-hour cap**, the **7-day cap**, or both, then finishes with **Save caps**. Those fields are in an editor that expands when the organization's row is clicked. The row is found on the Billing page, in the billing account's **Spend caps** section.